An agent interface that showed the model's comments between tool calls on Claude Opus 5 was reading `text` blocks. After a move to Claude Fable 5.2, those comments arrive in a different place: progress-update `thinking` blocks, no more than one ahead of each tool call. To show them, display the `thinking` blocks between `tool_use` blocks that have content, and request that content. For updates alone with reasoning hidden, set `thinking.display` to the beta value `"updates"`; for updates and reasoning together, set it to `"summarized"`.